Four IDs from the Claude Console and a working function that returns a Microsoft Entra token: that is what the developer of a hiking-trail description service on an Azure VM has collected. He doesn't yet know where any of it plugs in.

The Anthropic Python SDK gathers them in `WorkloadIdentityCredentials`, its credentials class for Workload Identity Federation, passed to the client as `credentials`. With his `fetch_entra_token` function defined in the same file:

```python
import os
import anthropic
from anthropic import WorkloadIdentityCredentials

client = anthropic.Anthropic(
    credentials=WorkloadIdentityCredentials(
        identity_token_provider=fetch_entra_token,
        federation_rule_id=os.environ["ANTHROPIC_FEDERATION_RULE_ID"],
        organization_id=os.environ["ANTHROPIC_ORGANIZATION_ID"],
        service_account_id=os.environ["ANTHROPIC_SERVICE_ACCOUNT_ID"],
        workspace_id=os.environ.get("ANTHROPIC_WORKSPACE_ID"),
    ),
)

message = client.messages.create(
    model="claude-opus-5-6",
    max_tokens=1024,
    messages=[{"role": "user", "content": "Describe a lakeside loop trail."}],
)
```

The provider is the function itself, written without parentheses, because the SDK calls it again for each refresh. The rule, organization and service account IDs are read with `os.environ[...]`, while the workspace ID comes through `os.environ.get`. The SDK exchanges the managed identity token for an Anthropic access token and uses it to call Claude.